A software architect choosing a model for an internal chat tool needs answers grounded in his company's own code, which no public model has studied, and he wants to hear why another company picked what it did. Beyang Liu, CTO and cofounder of Sourcegraph, explained the choice for Cody, Sourcegraph's AI coding assistant, in Anthropic's case study. "We've decided to use Claude as our default chat model in Cody," he said. "It's fantastic at incorporating the context we provide into accurate answers about a user's private codebase and writing code that fits within the context of your code." Liu was speaking of the Claude 3 family. He added that the models, from Opus to Haiku, provided several great points along the frontier of speed and intelligence that powered multiple Cody features.